# Worked example: from a delegated task to a catalog entry (Claude Agent SDK workshop, Python)

Suppose your main agent in Anthropic's Agent SDK workshop (`anthropics/agent-sdk-workshop`) drafts reports, and you want each draft checked for spelling and grammar. Should that become a sub-agent, meaning a specialist to which the main agent delegates?

The workshop's test is to ask what you would give to a specialist employee and what you would keep for yourself. A writer would plan and draft the report personally but could hand the finished text to a proofreader, so proofreading passes the test.

Creating the sub-agent means adding one entry to `SUBAGENT_CATALOG`. This single dict makes up the workshop's whole sub-agent library, and its type is `dict[str, AgentDefinition]`: the string is the sub-agent's name, and the `AgentDefinition` holds its `description`, `prompt`, `tools` and `model`.

```python
SUBAGENT_CATALOG: dict[str, AgentDefinition] = {
    ...
    "proofreader": AgentDefinition(
        description=(
            "Corrects spelling and grammar. Use when you have a "
            "finished draft that needs a final language check."
        ),
        prompt=(
            "You are a proofreader. You will receive a finished draft. "
            "Correct spelling and grammar without changing the meaning."
        ),
        tools=[],
        model="haiku",
    ),
}
```

The `prompt` opens with "You are a proofreader" because it serves as the sub-agent's system prompt and is therefore written from the sub-agent's own perspective, much like a briefing given to the employee in the test above.

To put the proofreader to work, add the same name to `SUBAGENTS` in the `config.py` of any breakout, then run the breakout again:

```python
SUBAGENTS = ["researcher", "proofreader"]
```

When the main agent calls the `Task` tool after the re-run, "proofreader" is one of the sub-agents it can choose.